Carlos, who administers Claude Code for a nonprofit's small tech team, wants everyone to have one plugin from Anthropic's own catalog. He has started hunting for a repository address to register that catalog first.

He can skip that step. Anthropic's official marketplace, `claude-plugins-official`, needs no `extraKnownMarketplaces` entry when `enabledPlugins` sets one of its plugins to `true`. The entry declares the marketplace by itself, wherever these keys apply. In managed settings, the organization-wide policy, Carlos writes the following, with the plugin's real name in place of `name`:

```json
{
  "enabledPlugins": {
    "name@claude-plugins-official": true
  }
}
```

One exception matters. If Carlos enabled none of its plugins but still wanted the official marketplace registered on every machine, nothing would declare it implicitly. In that case he must give `claude-plugins-official` an explicit `extraKnownMarketplaces` entry.